**Q: Exact list, please: which typefaces does Anthropic's frontend design prompt call out by name?**

Anthropic's sample `<frontend_aesthetics>` system prompt, a snippet for encouraging better frontend design when models such as Claude Opus 4.5 and Claude Opus 4.6 build web apps, labels Inter, Roboto, Arial and system fonts as overused. Space Grotesk appears separately, near the end, as an example of a common choice that Claude tends to converge on from one generation to the next.

The prompt doesn't prescribe a replacement font. It describes the qualities it wants:

```text
- Typography: Choose fonts that are beautiful, unique, and interesting. Avoid generic
fonts like Arial and Inter; opt instead for distinctive choices that elevate the
frontend's aesthetics.
```